When an agent's command-line tool needs an API key in the Claude Managed Agents beta, the key can be substituted at egress by storing it as an `environment_variable` credential in Vaults. The same approach serves any secret-protected API that is not an MCP server. If that credential is unsuitable, as on a self-hosted sandbox, use a custom tool so that the secret stays host-side. Vaults accept two further credential types, `mcp_oauth` and `static_bearer`.